`fallbacks: "default"` sometimes leaves a request refused in server-side fallback, the Claude API beta that retries refusals on another model. The refusal category might have no recommended model that your account can access. Replacing `"default"` with a list that names models is worth a try, provided the requested model has permitted fallback models. A list does not help when the refusal falls in an excluded category, because server-side fallback never retries those categories.